**Signing in to a gateway that uses a private CA**

A Claude apps gateway certificate issued by a private certificate authority (CA) only verifies if the machine running the Claude Code CLI trusts that CA. Without that trust, `/login` fails with "Could not verify the gateway's TLS certificate" or `SELF_SIGNED_CERT_IN_CHAIN`. The remedy depends on where the CA is. With the CA present in the operating system's trust store, developers need a current runtime. With the CA absent from it, the variable to use is `NODE_EXTRA_CA_CERTS`, set to the CA certificate PEM ahead of launch. Developers still get the fingerprint prompt on first connection.